**Folder paths leaking into uploads**

An architecture firm's sync script sends drawings and notes to Claude's file storage using the full local path, such as `C:\Projects\Library\notes.txt`. Every upload is refused with a 400 error.

The Files API validates file names. A name must be 1–255 characters long, and it can't contain `<`, `>`, `:`, `"`, `|`, `?`, `*`, `\`, `/`, or Unicode characters 0–31. The path breaks the rule with its colon and its backslashes. Cleaning the name before upload solves it:

```python
import re

def clean(name):
    name = re.sub(r'[<>:"|?*\\/\x00-\x1f]', "_", name)
    return name[:255] or "file"
```

Cutting at 255 characters can remove an extension from a very long name, so the script may need to handle that case. The name should be right the first time, because files can't be renamed after upload.